**Rollout note for an OAuth-protected MCP server on a Claude Enterprise tunnel**

*I'm drafting the announcement for our new tunneled MCP server, which uses OAuth. Can I tell everyone it will already be connected when they open Claude, with no login step?*

Leave the login step in your announcement. With an MCP server behind a Claude Enterprise MCP tunnel, each member signs in to that server through OAuth individually. The feature that might suggest otherwise is auto-connect with Enterprise Managed Auth, and it doesn't work through a tunnel. Your rollout note should therefore tell every person who will use the server to expect their own sign-in to the MCP server.